Memory is a Claude feature that lets Claude learn from the conversations a user has within a Project. In a Project set up for career planning, Memory allows Claude to remember things such as the user's career priorities, target roles and preferences. With those details retained, Claude can build on earlier discussions in the Project as the planning continues.